An indie game studio finds that its account on a coding-assistant platform has been limited and asks the help desk what it can do about it. Chloe, who answers the ticket, needs to know whether there is a step she can suggest.

The beta User Profiles API carries this information on the enforcement action, which is an unresolved limit that Anthropic has placed on the entity a user profile represents. `BetaUserProfileEnforcementActionNextStep` gives the next step on that action:

```
BetaUserProfileEnforcementActionNextStep = "verify"
```

The value `verify` means the end user can clear the action by passing an identity check. If Chloe sees it, she can tell the studio that this route is open. More values may be added, and an unrecognized value should be read as `null`, so her help-desk tool shows no next step when it meets one it does not know.